Work against the Claude API doesn't have to be typed by hand at a prompt. It can be driven from a script, from an automated pipeline, or from Claude Code, and the tool that fits all three is the `ant` CLI. For example, a pull request job can print a plan of resource changes for reviewers without changing anything, using the `ant apply` command from CLI version 1.30.0 or later:

```bash
ant apply --dry-run .
```